**OAuth client secret activities in the Claude Compliance API**

`platform_oauth_app_client_secret_created` and `platform_oauth_app_client_secret_revoked` are a pair of activity types in the Claude Compliance API feed at `GET /v1/compliance/activities`. The first says that a client secret was created for an OAuth app, which lets the app authenticate with that secret. The second says that one of the app's client secrets was revoked, after which the app can no longer use it to authenticate.